**SEP-3398 and the March 2027 MCP release date**

SEP-3398, a Model Context Protocol (MCP) process proposal created 2026-09-17 and accepted 2026-10-14, proposes a new date for the specification release previously targeted for December 2026. The proposed date is March 30, 2027, the last Tuesday of March, and it is subject to confirmation in the transition calendar that the first release managers publish. The proposal gives July 28, 2026 as the last specification release and says the first cycle uses the planning completed in August 2026.